**A support chat loses its place right after the history is shortened**

A bike shop's support bot runs on a Claude API message thread, an append-only conversation that the API stores. Long chats get summarized by threshold compaction (beta, the `compact_20260112` edit), and the developer starts a new thread from the summary. To be helpful, she puts the customer's original greeting ahead of the summary. The reply looks fine, but the next continue request returns a 404 error.

Placement is the cause. The `compaction` block belongs in an `assistant` message with no messages before it. The request also must not end with an `assistant` message that holds anything besides the block. Break either rule and the API might serve the request without storing it.

The safe `messages` value for the create request:

```json
[
  {
    "role": "assistant",
    "content": [
      { "type": "compaction", "content": "Summary of the conversation: ..." }
    ]
  }
]
```

Any recent turns go after that message and end with a `user` message.